**Worked example: a first Python call to Claude from CI with WIF**

A developer wants a GitHub Actions job to call the Claude API using Workload Identity Federation (WIF), in which GitHub's OIDC token is exchanged for a short-lived Anthropic access token. Her federation rule, which defines the trusted workflow runs, already exists. She describes the setup in the job's environment:

```yaml
env:
  ANTHROPIC_FEDERATION_RULE_ID: fdrl_...
  ANTHROPIC_ORGANIZATION_ID: 00000000-0000-0000-0000-000000000000
  ANTHROPIC_SERVICE_ACCOUNT_ID: svac_...
  ANTHROPIC_WORKSPACE_ID: wrkspc_...
  ANTHROPIC_IDENTITY_TOKEN_FILE: /tmp/gha-jwt
```

Her rule covers multiple workspaces, which makes `ANTHROPIC_WORKSPACE_ID` mandatory. The organization value is her organization's UUID, and an earlier step writes GitHub's token to `/tmp/gha-jwt`.

After `pip install anthropic`, the Python script runs with an empty constructor, since the SDK collects those settings from the environment:

```python
import anthropic

client = anthropic.Anthropic()
message = client.messages.create(
    model="claude-opus-5-6",
    max_tokens=1024,
    messages=[{"role": "user", "content": "Hello, Claude"}],
)
```

Had the exchange been refused, the result would be a `401` `authentication_error` saying only `Authentication failed`, identical for every failed check. Her next stop would be `platform.claude.com/keys/workload-identity?tab=history` in the Claude Console, where the attempt's entry usually states why it was denied.

She also has an alternative to the token file. Python code can hand the SDK a token provider that requests tokens straight from `ACTIONS_ID_TOKEN_REQUEST_URL`, GitHub's token-request endpoint for the job. A colleague porting the job to Java would have to stay with the file, because Java is excluded from that option.